Checking that a change to the healthcare plugin's contracts engine works from end to end means exercising the running stdio MCP server, the engine's runtime surface. When such a change falls inside the plugin's `skills/contracts/` directory or `servers/documents/`, the instructions for Claude to follow are in a skill named `verify`. In the anthropics/healthcare repository, that skill is the file `plugins/healthcare/skills/contracts/.claude/skills/verify/SKILL.md`, and those two directories are the extent of what it covers.